`uploaded.id`, the ID returned by `client.beta.files.upload({ file })` in the TypeScript SDK, names the original file. It is not the ID that a Claude Managed Agents session reports once the file is mounted. Creating the session makes a session-scoped copy, and that copy has an ID of its own, found at `session.resources[0].file_id`.

```ts
const uploaded = await client.beta.files.upload({ file })
const session = await client.beta.sessions.create({
  /* ... */
  resources: [{ type: 'file', file_id: uploaded.id, mount_path: '/data.csv' }],
})
// session.resources[0].file_id !== uploaded.id
```